Where should a web chat feature built on Claude keep its credential? Not in the page, because code delivered to a user's browser can be read by that user, credential included. The usual arrangement has the page call a server that the developer runs, and that server stores the credential and contacts the Claude API. This server is the app's back end, the recommended place for a web app's Claude API calls.